A terminal tool for on-call engineers streams answers from runbooks. Its handler prints the text of every incremental event and crashed as soon as source references were turned on, because some events had no text in them.

Those events belong to the Claude API's citations feature. In a stream from `claude-opus-5-6`, a citation is a `content_block_delta` event whose delta has type `citations_delta` and a `citation` object. It falls between `content_block_start` and `content_block_stop` and shares its `index` with the `text_delta` events of the same block:

```sse
event: content_block_start
data: {"type": "content_block_start", "index": 0, ...}

event: content_block_delta
data: {"type": "content_block_delta", "index": 0,
       "delta": {"type": "text_delta", "text": "According to..."}}

event: content_block_delta
data: {"type": "content_block_delta", "index": 0,
       "delta": {"type": "citations_delta",
                 "citation": {"type": "char_location",
                              "cited_text": "...",
                              "document_index": 0, ...}}}

event: content_block_stop
data: {"type": "content_block_stop", "index": 0}
```

The fix is to check the delta's `type`, print `text` for `text_delta`, and store `citation` under the event's `index` for `citations_delta`.